Access is the Claude Enterprise rollout decision that covers surfaces and connectors. The administrator holding the Owner role takes part, along with two kinds of people: those who lead or champion the teams using Claude and can speak to their daily work and tooling, and those who answer for data risk and can sign off on connector access. The Owner gives them three things: which groups get which surfaces and connectors, the phase order, and the workflow behind each write grant, meaning each connector grant that writes.